A Mac fleet manager likes tidy profiles, one per purpose. Her existing profile tells Claude Desktop which inference provider to use, and she starts a second one for restricting downloads from remote development hosts.

The restriction is the `remoteFileDownloads` key, which chooses what users can download from an SSH host or a WSL Code session. When it is deployed through device management and a profile or policy already holds the inference provider or bootstrap keys, the key goes in that same profile or policy. She drops the second profile, updates devices to Claude Desktop 5.1231.0 or later, and adds `limited` to the existing one.

Because that profile holds more than app-behavior keys, any bootstrap server or Enterprise Admin Console in use needs the same value. If it leaves the key out, the key counts as unset.